A video game localization pipeline hands each chapter to a fresh helper agent, then waits for all of them before moving on. One long chapter stalls the whole batch, and every new helper starts without the context that earlier ones had built up.

With Claude Fable 5, two design choices address this. First, prefer asynchronous communication between the orchestrator (the coordinating agent) and its subagents (the helpers) over blocking until each subagent returns. Second, use long-lived subagents that keep their context across subtasks. These save time and cost through cache reads, and they avoid bottlenecking on the slowest subagent.

The developer can keep one subagent per language alive across chapters and let the orchestrator proceed while they run. A matching prompt line for Claude Fable 5 is:

```text
Delegate independent subtasks to subagents and keep working while they run.
```